A bike-shop chat widget prints Claude Haiku 5.5's reply word by word. The shop is rewriting its backend, with Java and Go as candidates, and wants a backup model to pick up declined questions during streaming.

Client-side fallback is the beta SDK middleware that retries refused Messages API requests on listed models, and in a stream it adds the fallback model's events to the open stream. Claude Haiku 5.5 is a limited case because its refusals have no credit token.

The TypeScript, C#, Java and Ruby SDKs never retry those refusals in a stream. The Python, Go and PHP SDKs retry them only before any output. Go would therefore recover a Haiku 5.5 refusal that arrives before text appears, while Java would recover none in a stream. In either language, the backend should still check the stop reason on the final message.